`delta.Delta.TryPickText(out var text)` picks the text part of a content block delta in the Claude API C# SDK. The `delta` variable comes from an earlier `TryPickContentBlockDelta` call on a `RawMessageStreamEvent`, the stream's event type. Once both calls succeed, `text.Text` can be written out immediately:

```csharp
if (streamEvent.TryPickContentBlockDelta(out var delta) &&
    delta.Delta.TryPickText(out var text))
{
    Console.Write(text.Text);
}
```

This is for display as the text arrives. The complete content should be read from the final `Message` that the SDK builds.